Someone keeps flooding a gardening forum with spam sign-ups, and the volunteer who moderates it has collected the addresses they came from. He wants to check those addresses and find out whom to complain to.

Three tools in the IPGeolocation.io MCP Server address this. The server is the official one from ipgeolocation.io and can be added to Claude from the Claude marketplace. Its IP security and abuse contact tools are:

```
check_security
bulk_security_check
get_abuse_contact
```

The first two are for IP security. `check_security` is the plain version, and `bulk_security_check` is the bulk version, which suits his list and has a default cap of 1,000 items per request in this MCP server. The third, `get_abuse_contact`, handles abuse contact lookup. An abuse contact is the party that receives reports of misuse, which is what the moderator needs for his complaint.